Update External Storage, the Claude API's beta endpoint for renaming an External Storage bucket or clearing its name, returns a `BetaExternalStorage` object. An example 200 response has nine top-level fields: `id`, `created_at`, `display_name`, `provider_config`, `setup_template_version`, `status`, `type`, `updated_at` and `user_profile_id`. In it, `status` is an object, `{"type": "pending_configuration"}`, and `type` is `"external_storage"`.